**Checking signed verdict requests**

Because verdict requests from Inference hooks arrive signed with the organization's signing secret, the AI security server that receives them is expected to check those signatures. Secret rotation affects that check. It is an immediate cutover in which no request ever carries both signatures, so there is no overlap period, yet requests signed with the previous secret can still show up briefly afterward. This checking step is called signature verification, and it belongs in any server a Claude Enterprise organization builds for the feature, which other organizations cannot use.